**Why does the tutorial's cleanup bother writing results into `messages` if the script exits right afterward? Looks like dead code to me.**

In that program the results go nowhere: the cleanup step of the Python async tool loop tutorial (Claude Messages API, `claude-opus-5-6`) makes no API request, and `messages` is discarded on exit. They start to matter once your application keeps the history and sends the conversation again later. The cleanup adds the final results that were never sent and a `failed` result for each call that it stopped, so the stored conversation has those calls ended. To benefit, save `messages` right after the cleanup ends the calls. Do it even when the loop failed.